Volatility, stress, scenario and risk-driver numbers in an advisor's prep document have to come from a connected system. If no portfolio analytics platform is connected, Claude may not estimate them from the holdings, from rules of thumb about asset classes or from assumed sensitivities. Quoting is allowed where a different connected system supplies the number, provided the attribution and reference accompany it. Where analytics are available, they sit on top of the performance and drift figures from the portfolio data source as an addition only. These limits come from `/pre-meeting` in Anthropic's Claude for Financial Advisors plugin.